A kiosk in a utility company's visitor center shows a freshly generated deck on renewable energy, and the file only has to land somewhere local so that a viewer can open it. The developer has already pulled `file_id` from the response of a Claude Messages API call that used the `pptx` Agent Skill.

The Files API handles the download. With the Python SDK, and with `Path` and `tempfile` imported, this saves the deck to the system temp directory:

```python
if file_id:
    output_path = Path(tempfile.gettempdir()) / "renewable_energy.pptx"
    file_content = client.files.download(file_id=file_id)
    file_content.write_to_file(output_path)
    print(f"Presentation saved to {output_path}")
```

The `if file_id:` guard skips the download when no ID was found. `client.files.download` returns the file content, and `write_to_file` puts it at `output_path`, which the kiosk passes to its viewer.